Okta's API Access Management is a prerequisite for federating an Okta service application to the Claude API. The feature is required for custom authorization servers, and Workload Identity Federation with Anthropic only works with tokens from a custom authorization server (Okta's `default` server included). An Okta organization should therefore have API Access Management enabled before anyone configures the audience, scope or access policy for the Claude API.